An online furniture shop has thousands of old product descriptions to rewrite. Its developer, Priya, wrote a script that sends them to Claude one at a time and waits for each reply. Nobody needs the new text until next week, yet the script occupies her terminal and the bill keeps growing.

The Message Batches API on Claude Platform fits this job. It processes large volumes of Messages requests asynchronously, which means Priya submits the requests together and collects the answers later instead of waiting on each call. It also reduces costs by 50%, which makes it suitable for bulk operations like hers.

The workflow has three stages: create and submit a batch of requests, monitor the batch's processing status, and retrieve the results once processing ends. In the Python SDK, the Claude Cookbook's batch processing tutorial (October 8, 2024) performs these stages with calls under `client.beta.messages.batches`.